Omar keeps a spreadsheet of which tools and repositories Claude can use in each part of his company's Slack, and it keeps falling out of date. He also wants to give one channel a single extra repository.

Claude Tag, which is Claude working in a team's Slack channels, shows this on the admin page of every scope (the Slack root, a workspace or a channel). The Claude's access table there names each connection, plugin, skill, repository and bundle reaching that scope, with connections displayed as connectors. A bundle is a reusable set of connections, repositories, domains, plugins and instructions. The Inheritance column tells Omar where each entry originates. What the table shows belongs to Claude Tag itself; nobody's personal connectors are included.

For the extra repository, he uses `Add` on the channel's page, which grants one item with no bundle needed.